**Git status after the agent's first commit**

A coding agent commits, and the git status rendered at the top of its next request no longer matches the previous one. Working directories, user or account lines, clocks, feature flags, model and client version strings, token and turn counters, and re-read memory or instruction files drift the same way. With preserved thinking on Claude API models like Opus 5.5+, that drift invalidates later reasoning. Moving the value out of the `system` prompt into a re-rendered first user message doesn't help, because prompt assembly covers both places.